Reliability Monitor is a Windows tool that displays a daily timeline of app crashes and hangs. For an admin looking into an Office problem that occurred during a Claude for M365 session, it serves two purposes. It confirms that the reported problem really happened, and it shows how often the problem repeats. The tool is available on Windows only and is checked right after the user's report and transcript are collected.